**Q: I've set up an external key config in my Anthropic organization. Is there an API call to check that it actually works with our KMS?**

Yes. The Claude API has a Validate External Key endpoint for this purpose:

```
POST /v1/organizations/external_keys/{external_key_id}/validate
```

Replace `{external_key_id}` with the ID of the External Key that you want to check. The call validates that external key config against the customer's KMS (key management service), which in your case is the KMS that the config points to. Note that the method is POST even though you are running a check, and that the route sits under `/v1/organizations/external_keys/` and ends with `/validate`.